Running a legal workflow from start to finish with one command is the purpose of a group of agents that carry names resembling job titles. Claim Chart Builder, Termination Reviewer, DSAR Responder and Vendor Agreement Reviewer are four of them. For instance, typing the command below starts the Vendor Agreement Reviewer:

```
/commercial-legal:review
```

Anthropic's Claude for Legal repository calls these its named agents.